Four values help diagnose a Workload Identity Federation failure against the Claude API: `iss`, `sub`, `aud`, and the lifetime computed as `exp` minus `iat`. If spiffe-helper stores your Idira Secure Workload Access JWT-SVID (SPIFFE identity token) in a file, one local command extracts them without sending the live credential to a website. It takes the token's second dot-separated part, base64-decodes it and parses the JSON, using `jq`:

```bash
jq -rR 'split(".")[1] | gsub("-";"+") | gsub("_";"/") | @base64d | fromjson
 | {iss, sub, aud, lifetime: (.exp - .iat)}' "$ANTHROPIC_IDENTITY_TOKEN_FILE"
```